**Who runs, where, and with which repository: assembling the request**

Opening a Claude Managed Agents session on GitHub code (beta, Java SDK) brings together an existing agent, an environment, an async tools setting, a vault holding the GitHub MCP credential, and the repository mount. Each maps to one method of `SessionCreateParams.builder()`. Below, `repo` is a built `BetaManagedAgentsGitHubRepositoryResourceParams`.

```java
var params = SessionCreateParams.builder()
    .agent(agent.id())
    .environmentId(environment.id())
    .asyncTools(BetaManagedAgentsSessionAsyncToolsEnabledParams.builder().build())
    .addVaultId(vault.id())
    .addResource(repo)
    .build();

var session = client.beta().sessions().create(params);
```

Reuse a stored agent ID here; `agents().create` does not belong in the request path.